# Troubleshooting: web search in Claude is missing, slow or returns a dead link

This entry covers web search in the Claude apps, the feature that grounds responses in content from the live web on supported models such as Opus 5.5, Sonnet 5.5 and Haiku 5.5.

**Symptom: search seems unavailable.**
Check the settings first. Click the "+" button in the lower left corner of the chat window and look for a checkmark next to "Web search". Members of a Team or Enterprise organization can switch it on only after an Owner or Primary Owner has enabled it for the whole workspace in Organization settings > Capabilities. In the new Claude experience, a missing toggle is normal, because Claude searches whenever it helps. If the settings and the model are right, connectivity is a possible cause, since search availability can vary with it.

**Symptom: one search takes longer than another.**
The time that a search needs is not fixed. It may vary with how complex the query is, so a difference between two questions is within expected behavior. While the search runs, an indicator shows that Claude is searching the web.

**Symptom: a source link doesn't open.**
Responses that use web search include citations and links for further reading, and now and then a website link may not function. This is a recognized limitation of the feature.

**If you still need help.**
Questions about web search and requests for support go through the Online Safety Contacts page of the Claude Help Center: https://support.claude.com/en/articles/11174660-online-safety-contacts